`code_execution_20250825` and `text_editor_20250728` are the tool versions to move to when Messages API code goes from Claude Haiku 3.5 or Claude Haiku 3 to Claude Haiku 5.5. Code using `code_execution_20250522` upgrades to `code_execution_20250825` or a later version, and code using the text editor tool upgrades to `text_editor_20250728`. These upgrades are additional: every change required for migrating from Claude Haiku 4.5 applies to these older starting models too.